**`role()` and `content()` on a `MessageParam` in the Claude API Java SDK v3**

`role()` works on a `MessageParam` in v3 (API version `2026-10-21`) just as it did in v2. `content()` returns a `MessageContentParam`. In beta it returns an `Optional<BetaMessageContentParam>`, because a beta system message can have no content. `_role()`, `_content()`, and `_additionalProperties()` are now on the class for the role, which you get from `asUser()`, `asAssistant()`, or `asSystem()`.